`http://localhost:8080/callback` is the redirect URL registered for the Asana plugin, and it is Claude Code's local OAuth callback. The plugin's README says the address is `localhost` by design: Claude Code runs on the user's own machine and catches the authorization code on a local listener. The port in the URL has to agree with the value given to `--callback-port` when the Asana server is added, which here means:

```
--callback-port 8080
```